An organization owner at a moving company mentions in passing that she changed where Claude runs for the estimates Slack channel. The developer's configuration hasn't been touched, but each Terraform apply for that channel now fails.

The owner moved the Claude Tag channel onto a restricted runner pool, and from that moment applies keep failing until `environment_id` names the pool. The same rule holds for a workspace. The value needed is the pool's ID, which starts with `ccpool_`.

Read it from `settings.environment_id` in the `anthropic_beta_claude_tag_slack_channel` data source, or in `anthropic_beta_claude_tag_slack_workspace` for a workspace. Then set `environment_id` to that ID in the resource's `settings`. Leaving the setting out doesn't help, because Terraform clears an omitted `environment_id`. Claude Tag's API is in beta, for Claude Enterprise organizations only.